**`advisorModel` in Claude Code**

`advisorModel` is the Claude Code setting that picks which model answers when Claude calls the server-side advisor tool. The key is unset by default, so the advisor stays off until someone gives it a value, and unsetting it again turns the advisor off. The advisor is deprecated and turns off starting in January 2027.

```json
{
  "advisorModel": "opus"
}
```

With this entry in a settings file, Claude's calls to the advisor tool are answered by an Opus model.